**`mail.port: 465 is a port for TLS from the first byte`**

This message comes from a self-hosted Claude Managed Agents server, which sends risk detection emails through the mail server named in its `mail` settings. It appears in the server log, and in the output of the `check-mail` command, when `mail.port` has the value 465. The remedy is to change `mail.port` to `587` and then restart the server.